**Q: Whose data terms cover the Claude Office add-ins when they run on Microsoft Foundry? And does adding a gateway in front change it?**

A: Anthropic's data use terms apply. On Microsoft Foundry (formerly Azure AI Foundry), Anthropic operates the Claude models as an independent processor for Microsoft. That holds whether the Claude for Microsoft 365 add-in calls your Foundry resource directly or reaches it through an LLM gateway.

Where the processing happens depends on how the Foundry deployment is hosted. For deployments hosted on Anthropic, prompts and responses are processed on Anthropic's infrastructure. For deployments hosted on Azure, Anthropic processes prompts and completions on Azure infrastructure. This differs from Amazon Bedrock and Google Cloud Vertex AI, where Anthropic collects information under that platform's terms and has no access to the customer's instance.